**Tool runner: the same loop, provided**

Claude's tool runner is the ready-made alternative to coding a tool-call loop by hand. In a hand-built Claude API agent with thinking, the program sends a request, puts the whole response with its thinking blocks back into the history, executes the requested tools, returns their results and repeats until Claude stops calling tools. The tool runner carries out that same cycle on the developer's behalf.